**Letter to a new teammate: the refund tool (Python, Claude API)**

You asked why our support agent has a hand-written loop when the SDK offers a tool runner. The reason is `issue_refund`, the one tool of ours that moves money.

The tool runner (beta) calls a tool function automatically each time Claude requests it. That suits lookups. Tools with side effects, whether they make financial transactions, send email or modify a database, need their inputs validated and their destructive operations held for a person's approval. The manual loop is the choice for that: when a response has `stop_reason: "tool_use"`, we check the amount and order number, ask the operator, and call the function only after a yes. The gate sits inline, just before the call.

Should you inherit a Python service that already uses the runner, know that gating differs by SDK. In Python, `runner.append_messages(message, tool_results)` does not prevent the call; the function still runs. Leaving the loop with `break` stops it, but the call stays pending, so run `runner.close()` before you break.

Owning the loop also means owning pauses. Our agent has web search, a server-side tool that runs in a sampling loop on the API side. When that loop reaches its iteration limit, the response arrives with `stop_reason: "pause_turn"`, and we continue by appending it and making another request. No client tool runs at that point. Our resume block comes right after every request, before the `tool_use` check, and it is capped. A loop that already appends and resends paused responses could do without the separate block, though it would still need the cap.